A graduate student in history uses AI only to fix commas and reformat footnotes, while she wrestles alone with a thesis argument that will not hold together. She senses that she is leaving something unused but worries about becoming careless. The Claude Academy course "AI Fluency: Framework and Foundations" recommends approaching AI as a thinking partner rather than just a tool, and it pairs that advice with a commitment to four things: effectiveness, efficiency, ethics, and safety. For her, the shift could mean laying out the argument in a conversation and working through its weak points with the AI, instead of handing over only mechanical chores. The commitment applies alongside the partnership, so she keeps asking whether the collaboration is effective, efficient, ethical, and safe.